The request hook of Claude Code's self-hosted Agent Proxy, an executable named `request` that can block or answer requests, sees paths and queries still percent-encoded. The server may route on a different form: it can decode the target, drop dot segments, repeated slashes, or `;` parameters, or ignore letter case. A hook has two ways to handle this. It can match the form the server routes on and block any path that is still encoded after one decode. Alternatively, it can pass only the targets it lists and block the rest.